**Q: I plan my Facebook content weeks out. How far ahead can Windsor.ai for Social Media schedule, and what else can it do on a Page?**

The limit is 29 days ahead for scheduled posts on Facebook Pages. Windsor.ai for Social Media, a Claude marketplace connector, can also list the posts you've scheduled or cancel them. For publishing, it supports text, link, photo, video and Reel posts, and it can upload images. Posts can be edited or deleted, and the connector can reply to Messenger messages. According to its listing, Claude asks for your confirmation before each of these changes runs.